Workload Identity Federation is a Claude API authentication method that Anthropic introduced on May 4, 2026. It replaces long-lived static API keys with short-lived OIDC (OpenID Connect) tokens issued by the developer's own identity provider. Named providers include AWS IAM, Google Cloud, GitHub Actions, Kubernetes, Microsoft Entra ID, Okta, and SPIFFE, and the list is not exhaustive. Issuers and federation rules are configured in the Claude Console, after which the SDK handles token exchange and refresh automatically.